Searching the Claude API's request parameters for a way to step in between Claude's tool request and the tool's execution will not turn one up, because that control lives in the SDK. The beta helper that automates the loop hands your code each assistant message ahead of tool execution, which covers many control needs, such as inspecting a result or retrying a turn. That helper is the tool runner, and it is not a black box, though human approval of calls should still use the manual loop.